Who published the plugin? Answer that first when you need an ID to add to a Claude Tag Bundle, the object that gives Claude tools in Slack and is managed through the beta, Enterprise-only Claude Tag API. If Anthropic published it, searching the Plugins API won't turn it up, because those plugins aren't listed there. If your own organization did, list plugins with the Plugins API, apply the `owner_type=organization` filter, and copy the `id` from the plugin you want.